To tell when a memory store was made and whether it has since been archived, check two RFC 3339 timestamps that the Anthropic Terraform provider returns. One records creation. The other records archiving and is `null` for a store that was never archived. In the `items` list of the `anthropic_beta_memory_stores` data source, they are `created_at` and `archived_at`.

```hcl
data "anthropic_beta_memory_stores" "stores" {}

output "created_times" {
  value = data.anthropic_beta_memory_stores.stores.items[*].created_at
}
```